When an enterprise firewall already permits every host that the standalone Claude Code command-line tool needs, two other Anthropic products still require more. Their application code and their user content arrive from Anthropic's CDN hosts, which sit outside the CLI's list of required hosts. The products in question are the Claude Desktop app and claude.ai opened in a web browser. Teams rolling out either one alongside the CLI should extend the network allowlist to cover those CDN hosts.